**New API error codes in the Anthropic Ruby SDK, December 2026**

`mcp_server_name_invalid` was added as an API error code in Anthropic Ruby SDK 2.21.0 on 2026-12-14. Version 2.23.0, on 2026-12-18, followed with three more: `organization_mcp_servers_disabled`, `organization_media_urls_disabled` and `schema_compilation_rate_limit_exceeded`. Version 2.24.0, on 2026-12-21, added `cmek_not_approved`, an error code that applies to message creation in the Claude API.